**Member call: anatomy of one browser operation**

A member call is a `tool_use` block that requests one operation from the Claude API's browser use tool (`browser_toolset_20260801`). Its `name` is the operation, its `toolset_name` is `"browser"`, and its `input` holds that member's parameters and nothing more. There is no `action` field. In this example, `navigate` receives only a URL:

```json
{
  "type": "tool_use",
  "id": "toolu_01NRLabsLyVHZPKxbKvkfSMn",
  "name": "navigate",
  "toolset_name": "browser",
  "input": { "url": "https://example.com/docs" }
}
```